The Brevo plugin for Claude lets Claude produce three kinds of content, as its Claude marketplace listing describes: HTML email templates, draft email campaigns and draft SMS campaigns. Whatever Claude generates in this way is saved directly to the user's Brevo account. The stated purpose of saving it there is that the user can review the material before sending it.